One failed test is enough for an MCP server or gateway to turn down a request that carries an agent's JWT from self-hosted Claude Managed Agents. The signature might not verify. The issuer (`iss`) or audience (`aud`) might be wrong, `exp` might have passed, or `iat` might lie ahead. The header's `typ` might differ from `agent+jwt`, or `token_use` from `agent`. A token can clear all of those and still come from an agent that should have no access, since the author of any agent can ask for a token for the same audience. The last requirement closes that gap: an access rule must allow the token's `agent_id`.